**Q: My `Read(./**/vendor/**/*)` rule lives in the root `.claude/settings.local.json`, so `./` means the repo root, doesn't it? I usually start Claude Code from `packages/api/`.**

No, `./` doesn't follow the settings file. A relative deny pattern in Claude Code anchors at the session's current working directory, even when the rule is stored in `.claude/settings.local.json` at the repository root. In a session working in `packages/api/`, your rule is anchored there and not at the top of the repository.

Because you start sessions from subdirectories, write the rules in that file as `//`-absolute paths:

```json
{
  "permissions": {
    "deny": [
      "Read(//absolute/path/to/repo/**/vendor/**/*)"
    ]
  }
}
```

Replace `absolute/path/to/repo` with your repository's real location.